Claude Managed Agents, currently in beta on Claude Platform, cannot supply HIPAA eligibility to a workload. The feature's HIPAA entry reads "Not eligible", and the entry extends to all of its sub-features. Agent configurations are among them: these are the reusable, versioned definitions that combine a model, system prompt, tools, MCP servers and skills. Defining an agent therefore falls under the same HIPAA status as any other part of Managed Agents.